A research workflow that gathers web content and runs code on it in one Claude API request can avoid execution-time billing altogether. The condition is the tool version: the request must include web search at `web_search_20260209` or later, or web fetch at `web_fetch_20260209` or later. When it does, the code execution tool is free, and its calls cost only the usual input and output tokens. Web search itself still charges per search performed.